**`sources.guest_policy` in `anthropic_beta_claude_tag_slack_channel`**

`sources.guest_policy` is a read-only block of the `anthropic_beta_claude_tag_slack_channel` data source in the Anthropic Terraform provider (`anthropics/anthropic`, public beta). The data source reads a Slack channel set up for Claude Tag. This block names the settings level that the channel's `guest_policy` comes from; that setting says what Claude does in a channel while a Slack guest is in it. Six nested attributes represent the levels:

```
sources.guest_policy.default
sources.guest_policy.slack_channel
sources.guest_policy.slack_default
sources.guest_policy.slack_grid_channel
sources.guest_policy.slack_parent_channel
sources.guest_policy.slack_workspace
```